**Q: I clicked Connect Claude account in Slack and got a page saying "Can't access this organization". Is Claude Tag broken for our company?**

Probably not. The full message reads, "You don't have access to this organization or it doesn't meet the requirements for Claude for Slack. Contact your organization admin to request access." Your Slack workspace is connected to a particular Claude organization, and the connect link opens claude.ai already pointed at that organization. The most common cause of this page is that the claude.ai account signed in on the browser where the link opened isn't a member of that organization. Look at the address after **Signed in as** on the page to see which account the browser is using.